In mid-2024, a developer at a property management company wanted Claude to describe photos of damaged fixtures. She looked for a way to attach the picture as a file, as she would in an email, and found her plan did not match the API.

According to a reference answer in the Claude Cookbook's retrieval augmented generation (RAG) guide, published July 2, 2024, images in a Claude API request had to be provided as base64-encoded content blocks within the `messages` array. They were not uploaded directly as files. Base64 turns the image's bytes into text that fits inside the request. Supported formats were JPEG, PNG, GIF and WebP.

Her fix was to encode each photo and place it in a content block in her message. The guide's judge, Claude 3.5 Sonnet, failed an answer that listed the formats correctly but claimed direct upload. These rules describe July 2024.